You signed in, you approved access, and yet claude.ai doesn't list the connector as connected. For an MCP server that uses OAuth and sits behind an MCP tunnel in Claude Enterprise, this outcome means that verification of the sign-in did not succeed. The next move is to match the symptom that you saw against a documented case, and those cases are collected in the sign-in troubleshooting entries for Claude Enterprise MCP tunnels.